# Three teams check model coverage for fallback credit

Fallback credit discounts the retry of a refused request on another model. It is in beta, it runs only on the Messages API (Managed Agents lack it), and its model coverage depends on the platform. Three teams looked up their own cases.

**The first team uses Claude Mythos 5.2.** The Claude API, Claude Models on Google Cloud (Anthropic managed and Google managed alike), and Microsoft Foundry (hosted on Anthropic) each support the complete set of ten: Claude Fable 5.2, 5.1, and 5; Claude Mythos 5.2 and 5.1; Claude Opus 5.6, 5.5, and 5; and Claude Sonnet 5.6 and 5.5. None of the AWS platforms lists Claude Mythos 5.2.

**The second team uses Claude Opus 5.6 and Claude Opus 5.5 on AWS.** The two Bedrock platforms split these models. Amazon Bedrock (bedrock-runtime) has three: Claude Fable 5.2, Claude Opus 5.6, and Claude Sonnet 5.6. Amazon Bedrock has six others: Claude Fable 5.1, Claude Mythos 5.1, Claude Fable 5, Claude Opus 5.5, Claude Opus 5, and Claude Sonnet 5.5. Claude Platform on AWS lists both Opus versions.

**The third team uses Claude Mythos 5.1 on AWS.** Claude Platform on AWS supports eight models, namely the three Fable versions (5.2, 5.1, 5), the three Opus versions (5.6, 5.5, 5), and the two Sonnet versions (5.6, 5.5). Neither Mythos model is among them. That leaves Amazon Bedrock as the AWS platform where Claude Mythos 5.1 has fallback credit.